Dynamic workflows are a Claude Code feature that runs many subagents from a script. In a Claude Enterprise organization that has applied the HIPAA configuration, the setting that brings Claude Code (local mode) and Cowork (local mode) under Anthropic's Business Associate Agreement (BAA), dynamic workflows are covered under the BAA. Local mode for Claude Code means the terminal or the Code tab of Claude Desktop on a member's own computer. The feature starts off, and an Owner turns it on in **Organization settings > Claude Code**.